**Listing agent and listed agent: update order after retirement**

A listing agent in Claude Managed Agents (beta) is one that lists other agents, and it depends on their models as well as its own. Once a listed agent's model is retired, creating a session with the listing agent returns a 400 error. The repair takes two updates in a fixed order. First, update the listed agent to a supported model, which gives it a new version. Second, update the listing agent so that its list references that new version instead of the old one.